Error 4705 in Zoom OAuth carries the message "Grant type not supported". The zoom-oauth skill in the partner-built Zoom plugin (anthropics/knowledge-work-plugins) says the solution is to use one of four valid grant types:

```
account_credentials
authorization_code
urn:ietf:params:oauth:grant-type:device_code
client_credentials
```

These belong, in the same order, to the Account (Server-to-Server), User, Device and Client (chatbot) authorization flows.